**Is Claude Opus 5.5 still the Opus model to pick for a new project?**

*I bookmarked Claude Opus 5.5 a while back as the newest Opus. I'm finally starting my app. Is it still the latest, or has it been shut off?*

Neither. Claude Opus 5.5 came out on September 22, 2026, and its lifecycle status is now "Active (legacy)". You can still call it, but it has been succeeded: Claude Opus 5.6 is the current Opus model. Anthropic suggests that users of Claude Opus 5.5 consider migrating to Claude Opus 5.6 and publishes a migration guide covering what changes between the two. Since your app is new, look at Claude Opus 5.6 first.